**The file path context menu**

The file path context menu in Claude Desktop's Code tab opens when you right-click any file path in the chat, diff viewer, or file pane. **Attach as context** adds the file to your next prompt. **Open in** opens it in an installed editor such as VS Code, Cursor, or Zed. **Show in Finder** on macOS, or **Show in Explorer** on Windows, opens the containing folder. **Copy** is a submenu that copies the file's **Absolute path**, **Relative path**, or **Filename**.